# Design note: upgrading Bedrock and Vertex integrations to Claude API version 2026-10-21

**Context.** A team calls Claude from TypeScript, C#, and Ruby services through the SDKs' Bedrock and Vertex clients, and keeps an inventory of dependency licenses. This note covers the inventory updates and one Ruby code cleanup for the upgrade.

**TypeScript inventory.** Mark `@anthropic-ai/bedrock-sdk` and `@anthropic-ai/vertex-sdk` as Apache 2.0 once they are at 1.0.0, the release in which each leaves the MIT License. If the team adopts `@anthropic-ai/foundry-sdk`, `@anthropic-ai/aws-sdk`, or `@anthropic-ai/google-cloud-sdk`, the same threshold holds: each one's 1.0.0 release brings the new license.

**C# inventory.** Record `Anthropic.Bedrock` and `Anthropic.Vertex` under Apache 2.0 starting at 1.0.0. `Anthropic.Foundry`, `Anthropic.Aws`, `Anthropic.GoogleCloud`, and `Anthropic.Mcp` likewise go from MIT to Apache 2.0 in their individual 1.0.0 releases. Their version numbers differ from that of the core `Anthropic` package, which moves to 13.0.0, so track each package on a separate line.

**Ruby code.** Search the services for `Anthropic::VertexClient::DEFAULT_VERSION` and `Anthropic::BedrockClient::DEFAULT_VERSION`. Neither constant exists in the Ruby SDK release for `2026-10-21`, so any use must be taken out as part of the upgrade.

**Decision.** Update each inventory line in the same change that bumps the package, since the license depends on the installed version. Any SDK or `ant` CLI version that predates `2026-10-21` support stays listed as MIT. Allocate no engineering work to the relicensing itself, which calls for no code change.